Marisela leads a game studio's tools team. They have defined an agent with its own instructions, a limited set of tools and a chosen model, and she wants the main conversation in Claude Code to run with that configuration. Now and then a teammate needs a different agent for just one sitting.

Claude Code 2.0.59 added two pieces that fit together here. The `agent` setting configures the main thread with a specific agent's system prompt, tool restrictions and model, which gives Marisela her standing arrangement. The `--agent` CLI flag overrides the agent setting for the current session. A teammate who wants an exception passes `--agent` when starting Claude Code, and the override applies to that session.